The Claude API's beta Get a Model endpoint, `GET /v1/models/{model_id}`, lists three headers, and each of them is marked optional:

- `anthropic-version` takes a string.
- `anthropic-beta` takes an array of `AnthropicBeta` values.
- `anthropic-workspace-id` takes a string.

A curl call can pass the first of these as follows:

```bash
-H 'anthropic-version: 2026-10-21'
```

Of the three headers, `anthropic-beta` is the only one typed as an array.